**After a few timeouts, my Claude eval won't redo those cases when I resume it. I write one line to `results.jsonl` per attempt, failures included. What did I get wrong?**

The failed attempts are in the wrong file. A row in `results.jsonl` occupies its `(case, rep)` slot, meaning that test case at that repetition, so it blocks resume. It also scores a plumbing problem as a model failure. Any attempt that never produced a scorable output belongs in a sidecar file, `errors.jsonl`, tagged with a failure class: harness/serving error, timeout, or served-model mismatch (the model that answered isn't the one you requested). Your timeouts should be logged there under the timeout class and never written to `results.jsonl`.